**Q: Building a cost spreadsheet for the Claude API. Should "batch" and "caching" be mutually exclusive options in my dropdown?**

Make them two independent switches. On the Claude API, the Batch API discount and the prompt caching discount can be combined, so one workload can benefit from both. The Batch API is meant for tasks that aren't time-sensitive, and prompt caching lowers the cost of repeated context.

Two details belong in the spreadsheet. First, cache read prices differ by model: Claude Opus 5.6 charges $0.20 per million tokens against a $4 base input price, while Claude Sonnet 4.6 charges $0.30 against $3. Second, Claude Managed Agents sessions have no batch mode, so the Batch API discount doesn't apply to them, although the prompt caching multipliers do.